**An overnight job that hits a brief outage**

A sales analyst schedules a pipeline report for 2 AM in Claude Desktop, on his company's third-party (3P) deployment. When the gateway returned a 529 error one night, he reran the report by hand at breakfast.

Claude Desktop v5.1231.0, dated 2026-11-10, changed scheduled tasks on 3P deployments to retry a run that fails on a server error from the provider or gateway, such as 500 or 529, before Claude responds. Retries end six hours after the first failure, so a 2 AM failure is retried until 8 AM at the latest. The retry covers errors that arrive before Claude responds.

The release also steadied sign-in: one refused token renewal no longer ends a sign-in through the gateway or identity provider.